**No logged timings: what the report says about current latency**

An application on the Claude API may have logs that show how long users wait now, or it may have none. With logs, a latency report takes the current figure from them. Without them, the report writes "not measured yet" in place of a number. The current setup does get timed whenever a change is tested, because each timed run measures it next to that change. The report heading that holds the logged figure or the "not measured yet" note is "Today's speed".